A script that logs the newest version ID of one particular Agent Skill needs the `latest_version_id` attribute of that Skill. The same object also reports when the Skill was created, in `created_at`, and how it is labeled, in `display_name`. In the Claude Python SDK, all three come back from `client.skills.retrieve()`.

```python
client = anthropic.Anthropic()

skill = client.skills.retrieve(skill_id="skill_01AbCdEfGhIjKlMnOpQrStUv")
print(skill.latest_version_id, skill.created_at, skill.display_name)
```